An executive coach has a client who tells staff to use AI but never touches it, and she wants examples of what senior people do with it themselves. Two Cox Communications leaders answered that in Anthropic's June 25, 2026 Q&A. Eric Pace, Head of AI, said he uses Claude Code "for pretty much everything" and has started using Cowork, which lets Claude complete tasks autonomously with local files, for long-running research tasks. He also built a personal-brand engine in Cowork. President Mark Greatrex said he tries to model behavior, which first means being curious, and uses Claude all the time as his thought partner. He said it broadens his field of view and makes him more creative and more productive.